Nobody ever turned Claude on in a particular Slack channel, yet removing that channel from Claude Tag with Terraform fails. One possible cause is the workspace: if it turns Claude on for every channel without its own value, this channel has Claude on by inheritance. The beta Claude Tag API, available only to Claude Enterprise organizations, usually rejects a removal in that state just as it would for a channel enabled directly. Removal with Claude still on succeeds in one case, which is a restricted compliance configuration.